Suppose your company wants its own staff's work, not just customer traffic, to run under Enterprise Frontier Safeguards (EFS), and it uses Claude Platform on AWS or Claude Models on Google Cloud (Anthropic managed). Skip the Verification Portal, the portal opened from the Console's Grants or Programs page, for this purpose. On both platforms, the route to using EFS in an internal organization goes through your Anthropic account team.